**Q: Do companies usually pick one way of running Claude on AWS and stick to it? Where can I see the options compared?**

Anthropic's page for the on-demand webinar "Enterprise Transformation with Claude on AWS: Paths to Production" says that most enterprises end up running more than one path. The four paths are Claude Platform on AWS, Claude on Amazon Bedrock, Claude Enterprise in AWS Marketplace, and Claude Desktop on Amazon Bedrock.

According to the page, the webinar covers which path fits which workload and why enterprises combine them. It also shows what Claude Code looks like live on each path, along with how real customers chose, what they were solving, and what shipped. The featured speakers are Jamal Arif of Anthropic and Ayan Ray of AWS.